**The lead/fetcher/writer split in Claude Managed Agents**

The lead/fetcher/writer split is a design for one multiagent session in Claude Managed Agents (beta) that separates reading untrusted web content from acting on it. The lead is the agent the session runs. It holds no built-in tools, and the `predefined_agents` list of its `subagents` names the other two agents. The fetcher holds only `web_fetch` and `web_search`, each with `allowed_domains`, and passes back short results in a format that its system prompt requests. The writer holds the tools that write files, run commands or change records, and it has no web tools.